**`server.json` and metadata updates**

`server.json` is the file a publisher submits to the Model Context Protocol (MCP) Registry with a server's metadata, and submitting a new one is how that metadata gets updated. The new `server.json` must carry a unique version string. A version's metadata is immutable once it has been published, similar to npm. The MCP Registry is currently in preview, so breaking changes or data resets may occur before general availability.